**Has Doppel's loop ever fixed a false positive without the customer having to do anything?**

It has, in a case described in Anthropic's Doppel case study. Routine Google Workspace notifications were being flagged as malicious across customer mailboxes. The cause was that Doppel's classifier put too much weight on a mismatch between the sender and the name in the signature. Doppel's Claude-based self-healing loop proposed a change to the rubric, checked that the change generalized and scored it against the evals. The patch was ready within hours of the initial miss, and no action was required from the customer.